A first-year accountant is building a control list for a wholesale distributor and must label each entry by type. The warehouse count and the supervisor's sign-off on large entries both depend on a person, and he is unsure whether they share a label.

They do. In Anthropic's finance plugin, the audit-support skill defines manual controls as controls performed by people using judgment, typically involving review and approval.

Its examples include both of his entries: physical inventory observation and count, and supervisory approval of journal entries above a threshold. The others are management review of financial statements and key metrics, three-way match verification of the purchase order (PO), receipt and invoice, account reconciliation preparation and review, vendor master data change approval, and customer credit approval. The label matters because the skill asks each test workpaper to record the control type as manual, automated or IT-dependent manual.